**Requests from people who never picked a workspace**

Not every request on the Claude API is tied to a workspace that its sender chose. Certain apps accept a Claude Console sign-in with no workspace selection, and the traffic from those people falls back to a single place. Should 30-day retention be switched on in that place, their requests are retained along with everything else sent there. That place is the organization's default workspace. The way to avoid retaining this fallback traffic is to put 30-day retention on a different workspace.